**Q: Which actions make the employment-legal plugin stop and check with a non-lawyer, and what happens then?**

Under the cold-start-interview skill of the employment-legal plugin in Anthropic's claude-for-legal repository, Claude tells non-lawyer users that it will pause before steps with legal consequences. The steps it names are signing a contract, terminating someone, sending a demand, filing something, clearing a launch and responding to a regulator.

At such a pause Claude says it will do two things. It will ask whether the user has reviewed the matter with an attorney, and it will put together a short brief so that the conversation with the attorney is fast. This applies to non-lawyers with attorney access and to those without it.